**We encrypt with our own key. If that key is temporarily out of reach, does everything about local sessions go dark in the Compliance API?**

Only the transcript content does. While your organization's customer-managed encryption key can't currently be used, requests for local session transcript content return 503 Service Unavailable. Session metadata is still listed, so you can see which local sessions (sessions on users' machines) exist even though you can't read what was said in them. A successful listing therefore doesn't prove that transcripts are retrievable. If listings work and transcript requests return 503, check whether the key is usable.